# Troubleshooting the Agent SDK credit on a Claude plan

The Agent SDK credit is the monthly amount that pays for Claude Agent SDK and `claude -p` (non-interactive Claude Code) usage on Pro, Max, Team, and Enterprise plans from June 15, 2026.

**Symptom: Agent SDK requests stopped partway through the billing cycle.**
Check whether the credit is used up and whether usage credits are enabled. With the monthly credit empty and usage credits not enabled, Agent SDK requests halt until the credit refreshes. You can wait for the reset at the start of the next billing cycle. Alternatively, with usage credits enabled, further Agent SDK usage is charged to them at standard API rates.

**Symptom: last cycle's leftover balance is missing.**
This is expected. The credit resets each billing cycle, and the unspent part does not roll over.

**Symptom: an Enterprise member cannot claim a credit.**
Look at the plan type and seat. Usage-based Enterprise plans carry $20 a month. Seat-based Enterprise plans give $200 to Premium seats, while members on Standard seats of a seat-based plan are not eligible to claim anything.

**Symptom: the credit has a balance, but an interactive Claude Code session hit a usage limit.**
The credit does not pay for that session. Claude Code used interactively in the terminal or an IDE runs on the subscription's usage limits, and so do Claude conversations on web, desktop, and mobile. Claude Cowork and other features that draw from usage credits are also outside what the Agent SDK credit covers.